**I've always reported "percent of tests passed." Why would that be wrong for a Claude app that detects duplicate bug reports?**

Your app is doing classification, and its eval dataset should contain labeled positives (real duplicates) and labeled negatives (distinct reports). Once it does, a single pass-rate lumps together two different failures: missing a true duplicate and flagging a unique report as a duplicate. You can't tell from one percentage which of these is happening.

For a classification task, the natural metric family is the confusion matrix, which separates outcomes by true label and predicted label. Report precision and recall on the positives, specificity on the negatives, and the false-positive rate, each as its own metric alongside overall accuracy.